A git worktree could be removed out from under a running Claude Code session in releases before v2.1.248, either by cleanup or by `git worktree remove`. The exposure came from sending the session to the background with `/background` or `←`, which let go of its lock. Claude Code v2.1.248 closed that gap for these backgrounded conversations, shown in agent view (`claude agents`, research preview), by having each hold the `git worktree lock` on its worktree while running.